One session at a time is the capacity of a single poller when Claude Managed Agents sessions run in NVIDIA OpenShell sandboxes through the claude-quickstarts demo. The limit follows from how the `ant` CLI treats the `--on-work` script: its return immediately stops the work item, meaning the queue entry issued whenever a session has something to run. Staying alive until the worker exits is therefore necessary, and that waiting is done by `on-work.sh`.